Tracking the lifecycle of Zoom users can be built from an API call and an event subscription: the integration adds a user through the Users API and subscribes to user events so that webhook notifications reach its endpoint. In the partner-built Zoom plugin for Claude (Anthropic's `knowledge-work-plugins` repository), the webhooks subscriptions reference summarizes the pattern as "Create user, subscribe to user events" and lists it among its skill chains under the name Users API → Webhooks.